**What to clean up when a linked customer's connection ends**

OAuth tokens stored for a customer are useless after that customer is unlinked from your app in Claude Platform OAuth (beta) Linked billing. They no longer work, and removing them from your secret store is fine. The customer's user profile is a different matter, since it remains in your organization after the unlink. In the Claude Console it appears with the status **Unlinked**.